**Q: Our IT team refuses to grant any access to the ERP. Someone told me that with Claude for Manufacturing's custom-connector skill, asking for a scheduled report usually gets past that. True?**

Yes, that matches the skill's guidance. It describes an IT refusal as common and says the situation needs a named escalation path rather than a stalled build. According to the skill, Tier 7 of its access ladder, the scheduled export, paired with an export request usually unblocks the case. The reason it gives is that IT is far more willing to schedule a report than to issue credentials. The claim is "usually," so an export request is not a guarantee.